**Respond automatically** is a per-channel Claude Tag setting. Turning it off stops Claude from starting work on its own in that Slack channel. The setting matters for cost because a working session that Claude starts by itself bills to the organization's usage balance and appears under the Proactive category on the analytics page at `claude.ai/analytics/claude-tag`. Reading the channel isn't billed in any case.